No action may follow a first-pass privilege review until the attorney has gone through every flagged (⚠️) entry and every recommended removal (❌). The report supports that work with the governing rule and pinpoint citations tagged `[UNCERTAIN — verify currency]`, totals for each state, a table setting out each flagged issue with evidence both ways and the call to make, a removal table that is logged rather than carried out, a tally of privileged entries, and notes on patterns. This is the output format of Anthropic's privilege-log-review skill in the claude-for-legal litigation-legal plugin.